**`get_page_text` suits text-heavy pages**

`get_page_text` returns what a page visibly says, as plain text, and gives priority to the main article content. Within the Claude API's browser use tool (`browser_toolset_20260801`), it is the read suited to articles, documentation and other pages that are mostly prose. It differs from `read_page`, whose output is the accessibility tree with a reference such as `[ref_2]` on each element. Whatever text the page supplies should be treated as untrusted input.